In a volunteer-coordination app for a food bank, Claude has two functions available, labeled `query` and `out`, each explained in two words. The developer sees the wrong one picked, or neither, and has been patching the problem in application code.

The place to fix it is the tool definition sent to the Claude API. Each user-defined tool has a `name` and a `description`, and Claude relies on the description to decide when to use the tool, so it should be detailed. Names should be clear and descriptive, in the style of `get_weather`, `search_database` or `send_email`.

For the food bank, `query` becomes `search_database`, described as "Search volunteer records by name or shift. Call this when a coordinator asks who is available." Likewise `out` becomes `send_email`, with a description of what it sends and when it applies.